**Handing Claude a hardware datasheet**

Henrik writes firmware and has a sensor datasheet as a PDF. Working in the Claude Code CLI, he screenshots it page by page and drags each picture into the terminal.

His workaround matches what the CLI lists for attachments: images, added by paste or drag. The Code tab in Claude Desktop accepts both images and PDFs, so Henrik can attach the datasheet itself in a Desktop session.

For files he refers to with an @mention, both interfaces autocomplete the name as he types. Desktop has one exception: autocomplete isn't offered for the first message of a cloud session. Since the CLI and Desktop can run at once on the same machine and project, Henrik can open Desktop for the PDF and keep his terminal session going.